# Embedding Zoom Meetings with the Zoom Meeting SDK

The partner-built folder of Anthropic's knowledge-work-plugins repository on GitHub holds a Zoom plugin for Claude, which helps with planning, building and debugging Zoom integrations. One of its use-case guides, titled "Embed Meetings," deals with placing a complete Zoom meeting, including Zoom's own UI and features, inside a web or mobile application. The tool for that job is the Zoom Meeting SDK, and the guide lists zoom-meeting-sdk as the primary skill needed.

What a developer works with depends on the platform. On iOS, Android and Desktop, the guide lists a Native SDK. On the web it lists two view options, Component View and Client View.

Component View supplies extractable, customizable UI elements. The meeting is embedded in one specific DOM element of the page, which leaves the developer free to build an interface around it. Client View takes the opposite approach and opens a full-page meeting with the traditional Zoom UI.

The guide also separates two ways of finishing. A participant leaves with one call, and a second call, reserved for the host, ends the meeting:

```javascript
// Leave meeting (participant)
client.leaveMeeting();

// End meeting (host only)
client.endMeeting();
```

Client View adds a navigation step to departure. The application supplies a `leaveUrl` when it calls `init()`, and the user is redirected to that address on leaving. The guide's example uses `https://your-app.com/meeting-ended` as the value.